A 1920×1080 image becomes 1456×819 for a standard-tier Claude model, yet it fits a high-resolution-tier model unchanged. Rescaling code that assumes the wrong one of these sizes divides by the wrong numbers and silently displaces every point the Claude API returned. The assumption is controlled by two arguments of the Python resize helper, `max_edge` and `max_tokens`. Leave them at their defaults of `1568` and `1568` after calling a standard-tier model, and pass `2576` and `4784` after calling a high-resolution-tier one.

```python
import math


def count_image_tokens(width: int, height: int) -> int:
    return math.ceil(width / 28) * math.ceil(height / 28)


def resized_size(
    width: int,
    height: int,
    max_edge: int = 1568,
    max_tokens: int = 1568,
) -> tuple[int, int]:
    def fits(w: int, h: int) -> bool:
        return (
            math.ceil(w / 28) * 28 <= max_edge
            and math.ceil(h / 28) * 28 <= max_edge
            and count_image_tokens(w, h) <= max_tokens
        )

    if fits(width, height):
        return (width, height)
    if height > width:
        resized_h, resized_w = resized_size(height, width, max_edge, max_tokens)
        return (resized_w, resized_h)

    aspect_ratio = width / height
    lo, hi = 1, width
    while lo + 1 < hi:
        mid = (lo + hi) // 2
        if fits(mid, max(round(mid / aspect_ratio), 1)):
            lo = mid
        else:
            hi = mid
    return (lo, max(round(lo / aspect_ratio), 1))


standard = resized_size(1920, 1080)
high_res = resized_size(1920, 1080, max_edge=2576, max_tokens=4784)
```